# Troubleshooting: Cowork tasks and files on your computer

These entries apply to Cowork in the Claude apps where chat and Cowork are combined, so the message box has no separate **Chat** and **Cowork** options.

**A task shows a banner saying it runs only on this computer.**
This is an earlier task that ran locally. Such tasks are left on the computer where they ran so that you can complete them. Keep working on it in Claude Desktop.

**An earlier local task opens read-only on an Enterprise plan.**
On Enterprise plans, this happens when an admin turns off Cowork, either for your role or for the whole organization. The transcript should be saved ahead of that change. While the task is still active, type this command in it:

```
/export
```

If you hear that Cowork is about to be turned off for your role or organization, run the command in each local task whose transcript you want.

**A cloud task can't read a file on your computer.**
Check two things. First, confirm that the file is in a folder you connected, since Claude reaches no other folders through folder access. Second, confirm that Claude Desktop is open, because the connection goes through the app. With the app closed, the task continues running but your local files are out of reach.

**Claude reached something outside the connected folders.**
Look at which features the task used. Computer use (Claude clicking, typing, and navigating your screen), desktop extensions, and local MCP servers aren't restricted to the folders you connected.